**Briefing: linked billing on the Claude Platform**

Anthropic introduced linked billing on the Claude Platform in beta on November 17, 2026. The feature is for third-party platforms that offer Claude inside their own products, such as coding agents and workflow automation tools. It lets the end customers of those platforms pay for Claude API usage without sharing an API key. End customers keep the Anthropic billing they already have, and they set their own spend limits.

**The problem it addresses.** Paying for Claude API usage on a third-party platform usually means giving that platform an API key. A key works like a password: anyone who holds it can make requests that are billed to the customer, and the platform therefore has to keep it safe. Anthropic presents linked billing as a more secure alternative to that arrangement.

**Who supported it at launch.** On the day of the announcement, the platforms supporting linked billing included:

- Asana
- ClickHouse
- Factory
- Gumloop
- Harness
- Higgsfield AI
- Kilo Code
- Linear
- Major
- Mintlify
- Omni
- OpenArt
- Niteshift
- Railway
- Ramp
- Runlayer
- Tessera
- Tines
- Warp

An Anthropic customer using one of these platforms could, from launch, pay for the Claude usage there through its existing Anthropic billing and under a spend limit of its own choosing.